# How to run the MCP Inspector CLI against a server defined in a config file

The MCP Inspector CLI can target a Model Context Protocol (MCP) server as a positional stdio command, as a `--server-url` for HTTP/SSE, or by name from a catalog or config file. These steps use the file form.

**1. Select the server by name.** Pass the file with `--config` and the entry with `--server`:

```bash
mcp-inspector --cli --config ./mcp.json --server myserver --method tools/list
```

**2. Keep connection settings in the file.** The entry's headers, timeouts, OAuth, protocol era and roots all apply, resolved just as the Inspector's TUI and web client resolve them. To change headers for a single run, add `--header`. It overrides the file's headers for that run, and the file's timeouts and OAuth remain in force.

**3. Declare roots there too.** Roots are what a server receives when it calls `roots/list`; `@modelcontextprotocol/server-filesystem` makes that call to learn its allowed directories. The CLI offers neither a roots flag nor a `roots/set` method, so the config file is the only durable place for them. They are advertised when the connection opens.

**4. Browse resources.** `resources/list` and `resources/templates/list` run with no companion flags, while `resources/read` needs `--uri`.

**5. Page through a directory resource.** `resources/directory/read` also needs `--uri` and yields one page per run. Take `nextCursor` from the result and hand it back with the optional `--cursor`:

```bash
mcp-inspector --cli --config ./mcp.json --server myserver \
  --method resources/directory/read --uri "$DIR_URI"

mcp-inspector --cli --config ./mcp.json --server myserver \
  --method resources/directory/read --uri "$DIR_URI" --cursor "$NEXT_CURSOR"
```